**Q: Experienced with prompt caching, new to message threads. My continue request fails with `thread_unsupported_request`, but I count only a few `cache_control` markers in its body. What am I missing?**

You may be over the breakpoint limit. A Messages API request with `thread` (beta `message-threads-2026-08-12`, server-held conversations) can carry at most 4 `cache_control` breakpoints, and a fifth returns a 400 `thread_unsupported_request`.

Two things count that are easy to overlook. The top-level `cache_control` is one breakpoint. The breakpoints that your create request set on `system` and `tools` also count again on every continue request, even though those fields aren't resent. For example, one on `system`, one on `tools` and the top-level one already use three, so two more on message blocks in a continue request would make five.